Creating an external key config in the Claude API fails with HTTP 400 if the call relies on a user profile that is missing from the organization or has become inactive. The dependency can be direct, through the profile's ID, or indirect, through a resource like an External Key that is bound to the profile. In both cases the response to `POST /v1/organizations/external_keys` sets `error.details.error_code` to `user_profile_not_found`.